**The last two steps of a `data/` rebuild**

"Create the containers again" and "Revoke a replaced connect token" close the rebuild of `data/` without a backup on a Docker Compose MCP tunnel in Claude Enterprise. Create both containers after setup passes or after the certificate copy. Skip that step if "Switch to a CA that setup added" (CA means certificate authority) already did it. The revocation applies only when the connect token is new, in which case an Owner revokes the old token.